**Product spec: "Agent access" settings screen**

*Background.* Our authorization server accepts workload authorization grants, the short-lived JWTs Anthropic sends so that agents in Claude Managed Agents can get access tokens for our MCP server (beta, by request). Trusting a customer is a one-time setup of four steps: we tell them which scopes to request (and an `aud_tenant` per account where they can have several), we obtain and check their issuer URL over a channel that confirms their identity, we store the full URL with their account or accounts, and we give them a way to decide what their agents may do. This screen delivers the fourth step.

*Problem.* Checking only the issuer would let every agent in the customer's organization get access. The server therefore applies the customer's policy to each calling agent.

*Requirements.*

- **R1.** The customer can apply a single policy to all of their agents.
- **R2.** The customer can narrow access by `workspace`, with values like `wrkspc_01JwQvzr7rXLA5AGx3HKfFUJ`.
- **R3.** The customer can narrow access by `agent_id`, with values like `agent_011CYm1BLqPXpQRk5khsSXrs`.
- **R4.** Internally, an agent is identified by `iss` combined with `sub`.
- **R5.** No rule may match on the `nickname` claim.
- **R6.** Each account shows its `aud_tenant` identifier, for example `acme-prod`.

*Behavior behind R6.* Because we use `aud_tenant`, a grant that omits it is rejected. When it is present, the server confirms that the account belongs to the customer identified by `iss` and issues the token for that account.